**Q: Our team is fairly new to Adobe CX Enterprise. I figured we'd need to know the product inside out before Adobe CX Enterprise Coworker would be any use to us. True?**

Not according to the plugin's Claude marketplace listing. It says Adobe CX Enterprise Coworker helps marketers "turn ideas into action without requiring deep product expertise." The same sentence claims two other benefits: the plugin helps marketers expedite and automate workflows, and it helps them accelerate decision-making. These statements are the listing's own description of the product. The way of working it describes is natural language, which marketers and business practitioners use to reach insights, analyze customer experiences and complete marketing tasks across Adobe CX Enterprise.